**Updating a stack under another name ends in an instant error**

Suppose you try to update a CloudFormation stack whose name isn't the one in the **Connect storage** dialog's command, and the deploy for your Enterprise Frontier Safeguards (EFS, beta) bucket quits immediately. Leave that stack untouched and get in touch with your Anthropic account team. If you weren't updating such a stack, simply rerun the dialog's command without edits, since the failed attempt altered nothing. The error in both situations mentions `Fn::Select`, which points to a stack name that doesn't match `RoleDigest`.